**Deciding what to do when Claude's turn is incomplete and tokenless**

First look at why the response stopped. `end_turn` and `tool_use` are handled with separate steps of their own. Next, ask whether the context window filled up. If it did, cut the conversation down and begin the turn again. Otherwise pick one of three routes: resend an earlier resuming request (a request that carried a resumption token), restart the turn, or ask Claude to continue. This is the no-token procedure in Resumable Messages, a beta on Claude Platform.